# Decision guide: four answers to a DMCA takedown you received

The takedown skill in the ip-legal plugin of Anthropic's claude-for-legal repository offers four options in respond mode (`/ip-legal:takedown --respond`). The conditions and tradeoffs below are the skill's, and an attorney evaluates before you counter-notice or decide not to respond.

**If the sender is right, or the fight isn't worth it: A, comply.** The takedown stands and the content stays down, which may affect SEO, accounts under strikes policies and creators' livelihoods. Log the event, confirm that there are no counter-notice deadline issues, and move on.

**If you believe in good faith that the material was misidentified or removed by mistake: B, counter-notice under §512(g)(3).** This often applies where the use is licensed or fair use, or where the sender doesn't own the work. The counter-notice is sworn under penalty of perjury and consents to federal court jurisdiction. The sender then holds the decision for 10–14 business days: a lawsuit keeps the content down, and no lawsuit brings it back. Continue with `/ip-legal:takedown --counter`.

**If a business resolution is possible: C, engage the sender.** A license, a credit or removal of a narrower portion may settle it. The content remains offline during the conversation. Send an outreach letter, and do not send a counter-notice while discussions are live. Settlement-communication hygiene matters under FRE 408 or an equivalent rule, and protection comes from substance and context, not labeling.

**If the harm is small, you don't want the federal-jurisdiction admission, and you would rather deal with the sender separately: D, ignore and raise it elsewhere.** The content stays down. Where the takedown was made in bad faith, you may have a misrepresentation claim under §512(f) to assert on your own schedule, though that is its own fight.